Knowledge-synthesis, a skill in Anthropic's enterprise-search plugin, calls itself "the last mile of enterprise search." Its input is raw results from sources such as ~~chat, ~~email, ~~cloud storage and ~~project tracker, which are the plugin's placeholders for connected tools. Its output is one trustworthy narrative answer with a dated list of sources underneath. In the skill's example, four separate results about an API decision become a single paragraph saying the team chose REST over GraphQL.